A junior DevOps engineer at a publishing house is listing an identifier for every kind of spending limit and cannot find one for the company-wide case. Nothing is missing from his setup. In the Anthropic Terraform provider, a public beta, the `anthropic_beta_effective_spend_limits` data source gives each row of `items` a `scope` block and a `source` block, and two of their seven variants list no nested attributes in the schema: `organization` and `usage_tier`. This holds in both blocks:

```
items.scope.organization
items.scope.usage_tier
items.source.organization
items.source.usage_tier
```

There is no documented ID or tier field to read beneath any of these four paths. The other five variants differ, since `organization_service`, `rbac_group`, `seat_tier`, `user` and `workspace` each carry one read-only string. His list should leave the identifier blank for the two empty variants.